**Endpoint or Activity Feed: which one is the source of truth for Security posture changes?**

Neither is complete alone, and in the Compliance API each can show a change that the other does not. The Security posture endpoint reports current results and keeps no history, so past changes are not retrievable from it. The Activity Feed has different gaps: it can deliver an activity late, and it does not record every change.

Two consequences follow for stored feed data. You may see an attestation on the endpoint that is older than the first activity the feed has for that security control. In rare cases, a change has no activity at all. Comparing the two once a day reveals what your stored copy lacks.